The leadership team at a mid-sized HR software company agrees that a market shift is significant, but they are split between building now and waiting. Keiko, the chief product officer, wants clear choices on the table.

Four strategic responses to a significant trend are set out in the competitive-brief skill of Anthropic's product-management plugin (repository anthropics/knowledge-work-plugins):

- **Lead**: invest early and try to define the category or approach. This is high risk and high reward.
- **Fast follow**: wait for early signals of customer demand, then move quickly. The risk is lower, but it is harder to differentiate.
- **Monitor**: track the trend without investing yet, and set triggers for when to act.
- **Ignore**: explicitly decide that the trend is not relevant to your strategy, and document why.

Both options without investment still require work from Keiko's team: triggers for Monitor, a written reason for Ignore.